A podcast network moved its producers to Cowork on the web at the start of June 2026. The developer wants a quick terminal check of the conversations begun from that day onward.

Sessions that run in the cloud are listed by the Compliance API's remote session endpoint, open to Claude Enterprise organizations. A lower bound on `created_at` in RFC 3339 format selects the period:

```bash
curl --fail-with-body -sS -G \
  "https://api.anthropic.com/v1/compliance/apps/sessions/remote" \
  -H "x-api-key: $ANTHROPIC_COMPLIANCE_ACCESS_KEY" \
  -H "anthropic-version: 2026-10-21" \
  --data-urlencode "created_at.gte=2026-06-01T00:00:00Z" \
  --data-urlencode "limit=100"
```

The Compliance Access Key needs the `read:compliance_user_data` scope. The `--data-urlencode` options URL-encode the query parameters. The `gte` operator includes the given instant, and `limit=100` caps the response at 100 sessions. The reply holds session metadata in `data`, and a non-null `next_page` means more results remain.